**An answer that looks cut off after the first sentence**

A page showing only the opening line of a reply, or crashing on a missing key, often reads one block or expects every block to be cited. When `claude-sonnet-5-6` answers from search results through the Claude Messages API, the reply is divided into multiple `text` blocks. Collect all of them to rebuild the full text, and look for references only where the `citations` array exists. This Python snippet works on the response as parsed JSON.

```python
text_blocks = [b for b in message["content"] if b["type"] == "text"]
full_answer = "".join(b["text"] for b in text_blocks)
cited_blocks = [b for b in text_blocks if b.get("citations")]
```